**Deterministic checks in Claude Code**

Performance-critical checks, integrations with external tools, operations on the file system and quick deterministic validations are the cases for which the hook-development skill in plugin-dev points to a hook that runs bash. Its example runs a `validate.sh` script with `timeout` set to 60:

```json
{"type": "command", "command": "bash ${CLAUDE_PLUGIN_ROOT}/scripts/validate.sh", "timeout": 60}
```

A Claude Code hook with `"type": "command"` is known as a command hook.